**"Edit limit": setting a group spend limit on a Claude Enterprise plan**

"Edit limit" is the menu option that sets a group's per-user monthly spend limit on Claude Enterprise plans. Owners, Primary Owners, and custom roles with the Billing permission set to "Can manage" use it from Organization settings > Usage:

1. Select the "By group/tier" tab.
2. Find the group, click the menu button to its right, then click "Edit limit."
3. Select "No member limit," or select "Member limit" and enter an amount.
4. Click "Save."

The limit applies to all members of the group, except those with an individual spend limit, which governs them instead.